For a C# service that should reach Claude via AWS infrastructure with Anthropic as the operator, setup comes down to one package and one constructor call. The resulting object is used just as the first-party client would be, with unprefixed model IDs like `claude-sonnet-5-6`. Its class is `AnthropicAwsClient`, the Claude Platform on AWS client shipped in the package `Anthropic.Aws`.

```bash
dotnet add package Anthropic.Aws
```

```csharp
var claude = new AnthropicAwsClient();
```